**Organization plugins in the Anthropic Rust SDK**

The Anthropic Rust SDK reaches an organization's plugins through `client.organization().plugins()`. Each method takes its own params type, and awaiting the call returns the type given here.

The plugin resource has five methods. Three of them return a `Plugin`: `create(PluginCreateParams)` sends `POST /v1/organizations/plugins`, `retrieve(PluginRetrieveParams)` sends `GET /v1/organizations/plugins/{plugin_id}`, and `update(PluginUpdateParams)` sends `POST` to that same per-plugin path. `list(PluginListParams)` sends `GET /v1/organizations/plugins` and returns `Page<Plugin>`. `delete(PluginDeleteParams)` sends `DELETE /v1/organizations/plugins/{plugin_id}` and returns `DeletedPlugin`.

Three sub-resources sit under a plugin, and each has a different set of methods.

*Versions.* On `client.organization().plugins().versions()`, `create(VersionCreateParams)` posts to `/v1/organizations/plugins/{plugin_id}/versions`, and `retrieve(VersionRetrieveParams)` gets `/v1/organizations/plugins/{plugin_id}/versions/{version}`. Both return `PluginVersion`. `list(VersionListParams)` gets `/v1/organizations/plugins/{plugin_id}/versions` and returns `Page<PluginVersion>`. This sub-resource has neither an update method nor a delete method.

*Installation settings.* On `client.organization().plugins().installation_settings()`, a single setting is addressed by the path `/v1/organizations/plugins/{plugin_id}/installation_settings/{target}`. `update(InstallationSettingUpdateParams)` sends `POST` to it and returns `PluginInstallationSetting`. `remove(InstallationSettingRemoveParams)` sends `DELETE` to it and returns `DeletedPluginInstallationSetting`. `list(InstallationSettingListParams)` drops the `{target}` segment, sends `GET /v1/organizations/plugins/{plugin_id}/installation_settings`, and returns `Page<PluginInstallationSetting>`.

*Shares.* `client.organization().plugins().shares()` is the smallest of the three. Its only method, `list(ShareListParams)`, sends `GET /v1/organizations/plugins/{plugin_id}/shares` and returns `Page<PluginShare>`.

The deleting method is named `delete` on the plugin itself and `remove` on installation settings.